**I'm curious about the motivation here. Why did Anthropic bother adding security reviews to a coding tool like Claude Code?**

Anthropic gave its reason when it launched automated security reviews in Claude Code on August 6, 2025. Developers increasingly rely on AI to ship faster and to build more complex systems, and Anthropic argued that this makes ensuring code security even more critical. The two features it released, the `/security-review` command and a GitHub Actions integration, let developers integrate security reviews into the workflows they already have. The stated aim is to help catch vulnerabilities before they reach production.